For a subtitling service, Ana has a list of IDs for her translation helpers and no interest in any particular revision of them. She had begun writing a function that wraps each ID in an object before passing it to the lead agent.

The wrapper can be dropped. In Claude Managed Agents (beta), a coordinator's roster is the list of agents it may delegate to, held in `subagents.predefined_agents` of a `multiagent_20261001` block. An entry there can be a bare string such as `"agent_abc123"`. This shorthand references the latest version of that stored agent. In Python:

```python
multiagent = {
    "type": "multiagent_20261001",
    "subagents": {
        "type": "enabled",
        "predefined_agents": ["agent_abc123", spanish_translator.id],
    },
}
```

A string carries no version. To name a specific one, use the object form, such as `{"type": "agent", "id": spanish_translator.id, "version": 2}`. Strings and objects can appear in the same roster.